**How often does Claude Desktop on 3P rerun an MCP server's headers script? Ours is slow, and I don't want the headers expiring mid-conversation.**

Two integer settings on the `managedMcpServers` entry control the timing. `headersHelperTtlSec` is how long the helper's headers are reused before the script runs again, and it defaults to 300 seconds. `headersHelperRefreshBufferSec` is how many seconds ahead of that expiry the helper re-runs mid-session, with a default of 60.

Keep the buffer larger than the helper's typical runtime. If your script usually needs 75 seconds, the default buffer is too small:

```json
"headersHelperTtlSec": 600,
"headersHelperRefreshBufferSec": 120
```